**Registered yesterday, so why does it still need setup?**

Mei registered her astronomy-club app's bucket through a script yesterday. Today the Claude Console lists it as Needs setup under **Storage destinations**, and she wonders whether the registration failed.

It didn't. In customer-owned storage for Enterprise Frontier Safeguards (EFS, in beta), an External Storage is Anthropic's record of your bucket, and registering it is a separate stage from activating it. Needs setup is the Console's label for the Admin API status `pending_configuration`, which means registered and not yet activated.

After activation, and while no workspace uses the bucket, `status.type` is `available` and the Console shows Ready. That is the point at which Mei can attach the bucket to a workspace.